**We're porting Claude Managed Agents session code from Python to Go, with Java, C# and Ruby services to follow. Are the override field names spelled the same everywhere?**

No, several fields of the `agent_with_overrides` object, which changes an agent's configuration for one session in Claude Managed Agents (beta), are named differently by SDK language.

The field `mcp_servers` is `MCPServers` in Go, `McpServers` in C#, and `mcpServers` in Java and PHP. Go and C# differ here only in capitalization. The field `system` is `System` in Go and C#, and Ruby adds a trailing underscore to make `system_`. The field `inference_geo`, which sits inside the `model` override, is `InferenceGeo` in Go and C#, and `inferenceGeo` in Java and PHP.